# Design note: repository layout for plugins distributed through organization settings

**Goal.** Ship private plugins to members of a Team or Enterprise organization on claude.ai by syncing one github.com marketplace repository, the repository that lists the plugins and their locations.

**Decision 1: plugin folders live inside the marketplace repository.** Each is referenced with a relative path. Because organization sync packages every plugin as it distributes it, members don't need access to any separate source repository.

*Alternative considered:* one private github.com repository per plugin. Organization sync accepts a private github.com source that shares the marketplace repository's owner. However, when that owner is a personal GitHub account and the marketplace is added on or after December 10, 2026, the source must also be in the marketplace repository itself. Keeping the folders together satisfies the rule in either case.

**Decision 2: no plugin has a top-level `bin/` directory.** By default, claude.ai rejects a plugin that contains one. The check covers both routes into organization settings: marketplace sync, and direct upload to **Plugins & skills** or **Plugins** in **Organization settings**. The error starts with `Plugin contains a top-level bin/ directory`. During a marketplace sync the failure is partial: the offending plugin is rejected and the remainder of the marketplace syncs.

**Decision 3: executables go in `scripts/`.** Skills, hooks, and MCP server configs refer to them in this form:

```text
${CLAUDE_PLUGIN_ROOT}/scripts/<name>
```

**Resulting layout:**

```text
.claude-plugin/marketplace.json
plugins/deploy-tools/scripts/
```

The name `scripts/` is a choice. The requirement is that executables sit in a directory other than top-level `bin/`.